**The `aud` claim and gateway token checks**

The `aud` claim, a token's audience, is one of four things an LLM gateway should check on every identity provider token when it accepts company-account sign-in from Claude Code v2.1.347 or later. The others are the signature, the issuer, and the expiry. For an ID token, the accepted audience is Claude Code's client ID, or Claude Desktop's if the gateway serves both apps. For an access token, it is the audience assigned to the gateway. Accepting only these keeps out tokens issued for other applications.